Every thirty seconds, a background job at a podcast-hosting company asks the API whether any of its show-notes sessions has changed state. Nearly all of those requests report nothing new, and the job has become one more thing to keep alive.

Webhooks in Claude Managed Agents (beta) replace the loop. They notify the application when a session's state changes, with no polling involved. Setting them up has three parts:

1. Register the receiving endpoint in the Console.
2. In the handler, verify each delivery with HMAC before acting on it.
3. Fetch the details from the API afterwards.

The third step is needed because the payload is thin: a delivery signals that a change occurred, and the receiver retrieves the rest itself. For the podcast company, the handler verifies the delivery, fetches the session's details and then decides whether the show notes are ready to publish.